A drone surveying firm has one habit for every integration: find the key and store it. That breaks down when a developer lists what pilots want Claude to reach from Slack. How each service authenticates decides what goes into the Claude Tag Bundle attached to their channel.

The flight-log service takes an API key, so it gets a Bundle credential, as would a service that takes a password or a private key. The Claude Tag API, a beta for Claude Enterprise organizations only, can add it. The mapping tool uses an OAuth sign-in, which calls for a connector added to the Bundle in claude.ai; a client secret would go the same way. The open wind-forecast service needs no credential, so its host is allowed instead. The processing scripts on GitHub are handled by adding repositories to the Bundle.